Clarity and directness, specificity, XML tags for structure, and examples are four approaches to writing prompts for Claude that each get a lesson on Claude Academy. A learner looking for how to structure a prompt with XML tags, or how to provide examples, finds them in the course "Claude with Google Cloud's Vertex AI", under the module "Prompt engineering techniques".